# Code review: an agent created on every request

A pull request adds this handler, written with the Anthropic TypeScript SDK and Claude Managed Agents (a beta API under `client.beta`):

```typescript
async function handleRequest(environmentId: string) {
  const agent = await client.beta.agents.create({
    name: "Coding Assistant",
    model: "claude-opus-5-6",
  });
  return client.beta.sessions.create({
    agent: agent.id,
    environment_id: environmentId,
  });
}
```

**What is right.** The order of calls is correct. A session can only reference an agent that already exists, so `agents.create()` must come first. Passing the bare ID as `agent: agent.id` is also valid; the other reference form is an object that carries a version, `{ type: "agent", id: agent.id, version: agent.version }`.

**What must change.** An agent is a persistent, reusable, versioned object. This handler makes a new one for each request. In production, `agents.create` belongs in setup: run it once, save the returned ID, and hand that ID to each later `sessions.create`.

```typescript
async function handleRequest(agentId: string, environmentId: string) {
  return client.beta.sessions.create({
    agent: agentId,
    environment_id: environmentId,
  });
}
```

**The author's objection.** The author wanted some requests to use a different system prompt. A fresh agent is unnecessary for that. Although `model`, `system` and `tools` are defined on the agent, a session can replace them through the `agent_with_overrides` form of its `agent` field, and the replacement lasts for that session only.

**Suggested follow-up.** Nothing in this service requires programmatic provisioning, so the agent definition should move into a version-controlled file synced with `ant apply`. That leaves create and update operations (the control plane) to the CLI and sessions (the data plane) to the handler.